# Rollout note: giving a finance group Claude for Excel

**Goal.** Make Claude for Excel, the Claude add-in for Microsoft Excel, available to one finance group rather than to the whole company.

**Availability.** The add-in is generally available to Pro, Max, Team, and Enterprise plans.

**Admin steps.** All four happen in the Microsoft 365 Admin Center (https://admin.microsoft.com):

1. Under Settings, Org Settings, User owned apps and services, turn on "Let users access the Office Store".
2. Open Settings, Integrated apps, Add-ins.
3. Search Microsoft AppSource for "Claude for Microsoft 365".
4. Assign the add-in. An admin can target the entire organization or specific users or groups, and this rollout picks the finance group.

The admin account used for these steps should hold its role as permanently active. A role activated through Microsoft Entra Privileged Identity Management (PIM) is not recognized by the Integrated apps page, and deployment then fails.

**User steps.** Deployment does not finish the job, because each person still activates the add-in and signs in. The menu path depends on the platform:

- On Mac, the Claude add-in is under Tools, Add-ins.
- On Windows, it is under Home, Add-ins.

Once signed in, users can start working.

**Accounts.** A company that routes its AI traffic through Amazon Bedrock, Google Cloud Vertex AI, Microsoft Foundry, or an LLM gateway has another option: its admin can deploy Claude for Excel without individual Claude accounts.